Paying the nonprofit rate does not mean a reduced model lineup: the models match what standard Claude Team and Enterprise customers receive. A team of fewer than 150 people must take at least 2 seats. These terms belong to Claude for nonprofits, which Anthropic makes available at nonprofit pricing through its Team plan and its Enterprise plan.